Getting vendor-agreement-review, NDA triage and SaaS MSA review to apply a team's own positions and fallbacks, rather than generic ones, costs about 3-4 minutes of setup. A user who just wants to try the other commands can skip that step; the review skills then run on defaults and say so when they reach an unset position. The step is the playbook portion, Part 2, of the cold-start interview in the commercial-legal plugin of Anthropic's claude-for-legal repository.